`replayDlq` is the example dead letter queue (DLQ) replay worker in the Zoom plugin's distributed meeting fallback architecture, kept in the anthropics/knowledge-work-plugins repository. The DLQ holds failed messages. The worker receives up to 100 of them, moves each back to a topic with a `replayedAt` timestamp added, and acknowledges a message only after that move. Its `topic` parameter defaults to `'meeting.create.delayed'`.

```ts
export async function replayDlq(
  dlq: { receiveBatch: (n: number) => Promise<any[]>; ack: (msg: any) => Promise<void>; moveBack: (topic: string, msg: any) => Promise<void> },
  topic = 'meeting.create.delayed',
) {
  const failed = await dlq.receiveBatch(100);
  for (const msg of failed) {
    await dlq.moveBack(topic, { ...msg, replayedAt: Date.now() });
    await dlq.ack(msg);
  }
}
```